# Why write-only arguments come in pairs

Terraform normally notices a change because it has a saved value to compare with the configuration. Write-only arguments in the Anthropic Terraform provider remove the saved value on purpose, and this passage follows the consequences.

A write-only argument is one whose value Terraform sends to the API and then keeps out of both state and plans. The secret arguments of `anthropic_beta_vault_credential`, a credential stored in a vault for agents to use, work this way; `token_wo` and `secret_value_wo` are two examples. A deployment's GitHub repository token is write-only as well. Among Managed Agents resources, these two kinds of secret are the exceptions to the rule that configured values land in state as plain text.

Marking a value as sensitive is a weaker tool with a different purpose. It hides the value from plan output, yet state still records it.

The variables that feed write-only arguments should be ephemeral:

```hcl
variable "vault_secret" {
  type      = string
  ephemeral = true
}
```

Keeping nothing has a cost. Terraform can't detect that a write-only value changed, and it can't ask the API either, because the API never returns secrets. An engineer who supplies a different value for `secret_value_wo` and changes nothing else has made an edit that Terraform doesn't see, so the new secret isn't sent.

The provider solves this with a second argument. Every write-only argument has a companion whose name ends in `_wo_version`; `token_wo`, for example, pairs with `token_wo_version`. Changing the companion tells Terraform to send the value again. A rotation therefore has two parts: supply the new secret, and change the matching `_wo_version` argument.